The live transcription guide for the Zoom Video SDK on Windows, included in the partner-built Zoom plugin in the anthropics/knowledge-work-plugins repository, has a table of common language codes with six entries. The code `en` stands for English, `es` for Spanish, `fr` for French, `de` for German, `zh` for Chinese and `ja` for Japanese.